To react to session, participant, video, audio or screen share changes in a web app built on Zoom's Video SDK, the app subscribes a function to an event name and can later remove it. Subscribing passes the event name and a callback that takes the payload, and removal passes the event name and the handler. Anthropic's knowledge-work-plugins repository on GitHub holds a partner-built Zoom plugin whose Video SDK skill has an events reference for the Zoom Video SDK for Web, and it names these methods `client.on` and `client.off`.

```javascript
client.on('event-name', (payload) => { /* handle */ });
client.off('event-name', handler);
```